The transcript of a Claude Managed Agents session persists until the developer deletes it. A session, meaning a long-running interaction with an agent, is a stateful resource. On data handling, Managed Agents (beta) is not eligible for zero data retention (ZDR), and that status includes its webhooks, the notifications of major state changes. Self-hosted Managed Agents under Legacy ZDR is the exception.